The trade score is Polywhaler's 0 to 100 reading of one Polymarket buy, available to Claude through the Polywhaler plugin. It considers five things: how large a stake the buy puts on long odds, the kind of market, the buy's share of the market's volume, the wallet's age and the timing. The score is an algorithmic estimate from public trading activity and is not financial advice.